In a neighborhood association's online meeting, the chair silenced everyone at once, yet Omar's microphone button still looked live. Omar wrote the web app himself, and his button changed only when he clicked it.

The Zoom Video SDK for Web reports the current user's audio state through `current-audio-change`, whose payload has `action`, `type` and `source`. The `action` is 'join', 'leave', 'muted' or 'unmuted'. With 'join', `type` is 'computer' or 'phone'. With 'muted', `source` holds a value such as 'active' or 'passive(mute all)'. The mute cases in the Zoom plugin's example look like this:

```javascript
client.on('current-audio-change', (payload) => {
  const { action, type, source } = payload;

  switch (action) {
    case 'muted':
      console.log('Audio muted', source);
      updateMuteUI(true);
      break;
    case 'unmuted':
      console.log('Audio unmuted');
      updateMuteUI(false);
      break;
  }
});
```

Omar moves his button update into this handler so the button follows the reported audio state.